**What appears while Canopy loads and as it arrives**

During a wait, the interface can show shimmering skeleton placeholders, a circle that rotates on a 1s infinite loop, or a progress bar whose width changes smoothly. Content then arrives in sequence rather than all at once: each card is delayed 50ms on page load, and each board column is delayed 100ms as it slides up. These loading states and orchestrated entrances are requirements for Canopy, a JIRA-like project management app, written in `prompts/canopy/BUILD_PLAN.md` of the archived Anthropic repository `riv2025-long-horizon-coding-agent-demo`.